# Forum answer: "Do I need both `ant auth login` and an API key?"

> I'm trying Claude Managed Agents (beta) on the Claude API. One teammate told me to run `ant auth login`, and another sent instructions for exporting an API key. Which is right, and what happens if I do both?

They are alternatives, so choose one.

**Signing in with the CLI** is the recommended route for local development. `ant` is Anthropic's command-line tool, and this command opens your browser:

```bash
ant auth login
```

The first time through, you pick an organization (only when you belong to more than one) followed by a workspace. The Claude SDK and the CLI then use those credentials on their own.

**An API key** is the other route. Create a Claude API key and export it:

```bash
export ANTHROPIC_API_KEY="sk-ant-..."
```

Both the SDK and the CLI read that variable automatically. The export covers your current shell session only, so a new shell won't have it from this command.

**If you do both,** the variable matters. Automatic use of your CLI sign-in holds only while `ANTHROPIC_API_KEY` is not set. Check for it whenever you expect your browser sign-in to be in effect.

Two related points may save you a follow-up post. If you are on Windows and signed in from inside Windows Subsystem for Linux (WSL), launch your code from WSL as well so that it can locate the sign-in. And when the code moves to CI, or to a server that has an identity provider, set up Workload Identity Federation in place of the CLI sign-in.